A market researcher's script sends Claude one question that involves searching the web, and the answer is slow. From the script's side it is a single long wait, with no hint of whether searching or generating took the time.

The Claude API's own OpenTelemetry spans open up that wait. A span is one timed step, and Anthropic emits these for what the API does inside a request: each model run, each server-side tool such as `web_search`, each context compaction and each Managed Agents turn. The request itself has span kind SERVER, and the steps inside it have kind INTERNAL.

These spans never pass through the researcher's process. They go to an observability backend through a destination registered once in the Console, and they are available on the Claude API only. As of October 13, 2026 they were in beta, so names and attributes can change between versions.